"Only you" is a choice under Who has access in a Claude artifact's Share menu, and its effect on people invited by email (beta) depends on the plan. On Team and Enterprise plans, switching to it cuts off everyone invited from outside your organization and removes their invitations. On Pro, Max, and Ultra plans, invited people keep their access after the switch. Deleting the artifact is different: everyone you invited loses access.